**Reading what went into and came out of a Managed Agents turn**

What the agent produced during a turn (its messages, tool uses and tool results) is recorded as a JSON string in the `OutputMessages` OpenTelemetry schema, under `gen_ai.output.messages`. What it received (user messages, tool results, `system.message` events and other threads' messages) uses the `InputMessages` schema under `gen_ai.input.messages`. The system prompt uses `SystemInstructions` under `gen_ai.system_instructions`, but only a thread's first turn carries it. Neither the inputs nor the system prompt appear on an advisor thread. All three are Content attributes of the Claude API's `anthropic.session.turn` span.